**Q: Declined the save earlier, now I want the stress figures. Can I just ask in the same conversation?**

Yes. After a no, the portfolio-rebalance-review skill in Anthropic's Claude for Financial Advisors plugin tells Claude not to raise the save again in that conversation, but the advisor can reopen it. Asking for the analytics, asking for the current-against-proposed comparison, or saying yes after all counts as agreement. The reason is that Step 6's close, the chat message ending the review, has already told the advisor that the analytics need a saved portfolio. The skill then has Claude save the holdings to the analytics platform, run the analytics and fold them into the file already written.